**Our Claude Managed Agents agent declares an MCP server that uses OAuth. What does the Ruby call that stores its access token look like end to end?**

Store it in a vault, the credential container that a session attaches, by calling `client.beta.vaults.credentials.create`. Pass the vault ID first, then a `display_name:` and an `auth:` hash of type `"mcp_oauth"`. That hash carries `mcp_server_url`, `access_token`, `expires_at` and a nested `refresh` hash. The agent's MCP declaration carries no auth. Here is the call for Slack's server.

```ruby
credential = client.beta.vaults.credentials.create(
  vault.id,
  display_name: "Alice's Slack",
  auth: {
    type: "mcp_oauth",
    mcp_server_url: "https://mcp.slack.com/mcp",
    access_token: "xoxp-...",
    expires_at: "2026-04-15T00:00:00Z",
    refresh: {
      token_endpoint: "https://slack.com/api/oauth.v2.access",
      client_id: "1234567890.0987654321",
      scope: "channels:read chat:write",
      refresh_token: "xoxe-1-...",
      token_endpoint_auth: {type: "client_secret_post", client_secret: "abc123..."}
    }
  }
)
```